**Line by line: an annotated `cma-values.yaml` for a default GKE Standard cluster**

The file below configures `cma-sandboxes`, Anthropic's Helm chart that gives each Claude Managed Agents (beta) session its own pod, for a new Google Kubernetes Engine (GKE) Standard cluster.

```yaml
platform: gke
gke: {dns: nodeLocalCache, kubeDnsUpstreamIP: <address>}
egress:
  clusterCIDRs:
    - 203.0.113.10/32
  cmaServer:
    public: true
```

`platform` names the kind of cluster. Amazon EKS takes `eks`, and any other cluster takes `generic`.

`gke` matches the default DNS setup of new Standard clusters, kube-dns with NodeLocal DNSCache. Omitting it there lets the install succeed while sandboxes fail to resolve hostnames. Replace `<address>` with the output of this command:

```bash
kubectl -n kube-system get svc kube-dns-upstream -o jsonpath='{.spec.clusterIP}'
```

`egress.clusterCIDRs` holds your own addresses that sandboxes must not reach, here the Kubernetes API endpoint. Private ranges are blocked by the chart already. The install guide on GitHub explains when `egress.clusterIsPrivate: true` stands in for the list.

`egress.cmaServer.public: true` says that the Claude API has a public address. This setting, `platform`, and `egress.clusterCIDRs` are the three whose absence fails the install.

Before installing, give the namespace its Restricted Pod Security Standard labels, a Secret with the environment ID and environment key, and the TLS certificate of the dispatcher (the component that starts session pods). The guide lists the cluster-level prerequisites as well.

```bash
helm install cma \
  oci://us-docker.pkg.dev/anthropic-public-registry/sandboxes/charts/cma-sandboxes \
  --version 0.1.2 \
  --namespace cma \
  -f cma-values.yaml \
  --wait
```

Run the guide's preflight check next. For removal, `helm uninstall` alone is unsafe because it deletes the network policies while sandboxes keep running. Stop the dispatcher and delete the sandboxes first, in the order that the guide gives under Removal.